The CLAUDE.md project file in the anthropics/claude-agent-sdk-python GitHub repository lists the commands for linting, style and type checking. Two `ruff` commands cover lint and style across `src/`, `tests/` and `scripts/`. The first checks for issues and fixes them automatically, and the second formats the code. Type checking runs `mypy` on `src/` and `scripts/`.

```bash
python -m ruff check src/ tests/ scripts/ --fix
python -m ruff format src/ tests/ scripts/
python -m mypy src/ scripts/
```